Reauthentication can cost an MCP Task its result in Claude Managed Agents (beta). An MCP Task is an MCP call that can run longer than the usual time limit, in a session with async tools. If the session requires reauthentication before the task ends, the session goes idle with an error, and the script doesn't get the result. On first-party Claude Managed Agents, this can occur once a session is several days old, so start long MCP Tasks in a new session.